**Can I use the length of `enforcement_actions` as a lifetime "strikes" count for an end customer?**

No, the array shrinks. On a Claude Platform user profile, `enforcement_actions` lists just the restrictions and bans that are open right now. It is empty when none are, and an action is removed once it ends. A lifetime count has to come from your own storage, so save the actions as you read them.

You have plenty of chances to read them: create, retrieve, update and list responses all carry `enforcement_actions`, along with `enforcement_status`, which condenses the open actions into one value. One caveat applies on Claude Platform on AWS, where these fields don't always report actions.